Every time Jonas adjusts his recruiting assistant, he types whatever question comes to mind, skims the reply and decides that it seems fine. Last week he added a helper agent for résumé summaries, and he can't tell whether the assistant got better or worse.

Anthropic's Agent SDK workshop, which uses the SDK's Python API, recommends a basic routine for evaluating an agent:

1. Write down 5–10 test prompts that cover what the agent should handle.
2. Run them after each config change and score each one pass or fail manually.
3. Look for regressions, meaning cases that got worse. Enabling a sub-agent, a worker that the main agent delegates to, is one change worth checking this way.

Jonas can run the same written prompts with his résumé sub-agent off and then on, and compare the two sets of pass/fail scores.